# Design note: a usage journal mod for Claude Code

**Goal.** A Claude Code mod records a short summary of each session and shows earlier summaries the next time its user starts one on the same computer. Every part maps to a namespace of the mods API, the `$` argument that hooks receive.

**Session data.** `$.session.usage()` supplies context window use and plan limits. `$.session.messages()` supplies the transcript as a list of `{ role, text, toolUses }`, which is enough to count messages by role. The working directory and the model also come from `$.session`, and they label each journal entry.

**Storage.** Entries go in `$.store`, the JSON key-value store that is the plugin's own. It is kept between local sessions on the same machine, which matches the goal.

**Configuration snapshot.** Each entry notes the settings in force. `$.settings.read()` resolves to a single object merged by precedence from all sources in use, with the top-level keys of a `settings.json` file, such as `permissions` and `hooks`. To show where a setting came from, the mod reads the sources one at a time:

```javascript
const bySource = {}
for (const source of ['user', 'project', 'local', 'flag', 'policy']) {
  bySource[source] = await $.settings.read({ source })
}
```

Here `user` is `~/.claude/settings.json`, `project` is `.claude/settings.json`, and `local` is `.claude/settings.local.json`. The `flag` source covers what was passed with `--settings` and the SDK's inline settings, and `policy` is managed settings. Any source without settings resolves to `{}`, so the loop needs no special case.

**Optional extras.** An environment variable can switch the journal off. `$.env` provides `get` and `set`, and the variable name is written as a string literal. To file a summary elsewhere, `call` in `$.mcp` invokes a tool on a connected MCP server.